To keep the configuration tidy, an IT lead named Patrick wants to paste the same host list into both Google Cloud token entries of his self-hosted Agent Proxy for Claude Code. The list mixes his team's internal service with `storage.googleapis.com`.

The two entry types in the proxy's secrets file need different hosts. An entry with `identity: gcp_id_token` adds ID tokens to sessions' requests, and Google's API hosts should stay out of its `allowed_hosts`. Most blocks for dangerous cloud calls, the ones set with `SELF_HOSTED_AGENT_PROXY_BLOCK_DANGEROUS_CLOUD_CALLS`, don't cover that entry.

Patrick lists only his own service there, shown here as `example.com`:

```yaml
gcp-id:
  identity: gcp_id_token
  allowed_hosts: [example.com]
```

The `storage.googleapis.com` host goes in the `gcp_access_token` entry, which should list only Google's API hosts.